A wedding planner asks Claude for a dozen ideas for a rainy-day backup activity. Partway through, the list turns into advice to choose the second idea and a reason for doing so.

The discernment-nudge skill in Anthropic's anthropics/skills repository treats this as a boundary call. Its "nudge" is a short set of follow-up questions, added at the end of an answer, that help a user probe facts, reasoning or missing context. Pure brainstorming usually doesn't need one, because the user is the judge of the ideas. When a brainstorm shades into concrete recommendations, such as "go with option B because…", the recommendation part can merit a nudge even though the brainstorm didn't. For the planner, the twelve ideas call for nothing extra, while the advice to pick the second one is the part any follow-up questions would address.